LTM P/E, the last-twelve-months price-to-earnings ratio, is a calculated entry in the appendix of the S&P Global plugin's earnings-preview-beta report template. It equals the current stock price divided by the sum of four quarterly earnings-per-share (EPS) figures, Q1 + Q2 + Q3 + Q4. Every input in the formula is a hyperlink to its own appendix reference, and the result is labeled "S&P Capital IQ (calculated)". With the link markup removed, the formula reads:

```
Price $XXX.XX / (Q1 EPS $X.XX + Q2 EPS $X.XX + Q3 EPS $X.XX + Q4 EPS $X.XX) = XX.Xx
```